**Q: Can the PlanetScale plugin for Claude advise on indexes and migrations, or does it only fetch data?**

It can be asked for advice as well. The PlanetScale plugin's listing in the Claude marketplace includes example prompts aimed at database design and migration:

- "Help me design an index strategy for this query pattern"
- "What's the best way to run this schema migration safely on PlanetScale?"

These match topics that the listing attributes to the plugin's expert database skills, which include indexing strategies and production-safe migration workflows. After installation, you put such questions to Claude in natural language, the same way you would ask it to list databases or show a table's schema.